**Planning a tagging job that may touch private projects**

A project being private in claude.ai doesn't keep an automated tagging job from seeing or changing its project tags, the labels that classify Claude Enterprise spend. The job goes further than a person does because of the credential it uses with the beta Admin API for project tags: an Enterprise Admin API key, which both reads and sets tags on private projects.